**Q: I'm new to this. I set up the allowlist with just the "public web pages" and "package managers" entries, yet Claude still opens any site in the built-in browser. What did I miss?**

Both of those entries are objects. In Claude Desktop on third-party (3P), version 20.3155.0 or later, the built-in browser, previewed pages, and MCP Apps follow only the `allowedEgressHosts` entries that aren't objects. When every entry is an object, they treat the list as unset, so it doesn't limit which sites Claude opens in the browser or what previewed pages load.

To keep all of these closed, add `"none.invalid"`, an entry that matches no website, and leave `builtinBrowserAllowedDomains` empty:

```json
[
  { "host": "*", "tools": ["WebFetch"] },
  { "host": "$packageManagers", "surfaces": ["claude", "code"] },
  "none.invalid"
]
```